Two requests reach an assistant built on the Claude API. The first asks for recent coverage of a topic and supplies no link, so the web has to be searched and the findings cited. The second gives an exact address, such as a page on `docs.python.org`, and asks for its content to be read. Claude Platform has a separate tool for each case. The topic request belongs to the web search tool, and the request with a specific URL belongs to the web fetch tool.